Yusuf is writing test fixtures for a tool that displays one recorded change to an agent's saved notes. He needs a realistic response body to mock before connecting to AWS.

The beta Retrieve a Memory Version endpoint of the Claude API on Amazon Bedrock returns one entry in a memory's history. Anthropic's example 200 response has thirteen top-level fields:

```json
{
  "id": "memver_011CZkZBJq5dWxk9fVLNcPht",
  "content": null,
  "content_sha256": "ba7936d94c84d948a2232088f78228f175df6a8353b2d5bc9228eee5794a0024",
  "content_size_bytes": 28,
  "created_at": "2026-03-15T10:00:00Z",
  "created_by": {
    "session_id": "sesn_011CZkZAtmR3yMPDzynEDxu7",
    "session_thread_id": "sthr_011CZkZVWa6oJjw1rgXZpnBt",
    "tool_use_id": "sevt_011CZkZHLu7fYzm1hXNPeRjv",
    "type": "session_actor"
  },
  "memory_id": "mem_011CZkZ9X2dpNyB6YbtxvB6e",
  "memory_store_id": "memstore_01Wf3kQ8tZxB2mVr7HcJ4aNd",
  "operation": "created",
  "path": "/preferences/formatting.md",
  "redacted_at": null,
  "redacted_by": null,
  "type": "memory_version"
}
```

Here `type` is `"memory_version"`, `operation` is `"created"`, and `path` is `"/preferences/formatting.md"`. Yusuf should add a second fixture for a redacted version, where `content`, `path`, `content_size_bytes`, and `content_sha256` are `null`.